Some sessions on a self-hosted Claude Managed Agents server never make a tool call that needs a sandbox. To keep those sessions from using one, an operator can delay sandbox startup until the first tool call that requires it, by setting `scheduler.sandbox_claim` (`CMA_SCHEDULER__SANDBOX_CLAIM`) to `tool_call`. The default value, `immediate`, works the other way: a worker is allowed to start the sandbox at session creation, so the first tool call waits least.